A batch of simple tagging calls that never requested reasoning on Claude Opus 4.8 will run with reasoning enabled after the model ID changes:

```text
claude-opus-4-8  ->  claude-fable-5-2
```

Any tokens spent reasoning appear on the bill as output tokens, and they share the `max_tokens` limit with the reply text. Lowering `effort` cuts the amount. The cause is a difference in defaults: Claude Opus 4.8 thinks only when asked, whereas Claude Fable 5.2 applies adaptive thinking to Messages API requests that contain no `thinking` field. Such workloads belong on the migration review list.